**What kinds of firm data are investment firms opening up to AI agents?**

Anthropic's guide "The AI investment firm" lists tick stores, the security master, positions, the deal pipeline, portfolio-company metrics, and data warehouses. Data teams now make these available to agents as tools. The guide frames this as a change from how such systems were designed: most systems of record, it says, were built for a person looking at a screen. Opening them to agents does not mean opening them to everyone, because access is set by team and business unit. This work falls under the use case the guide calls building systems for agents as well as people.